**Mid-conversation system messages: products and eligibility.** This Claude Platform feature introduces system instructions after a conversation has started, and only select Claude models support it. The Messages API version is a message with `role` set to `"system"`, appended to `messages` where the instruction should begin to apply. The Managed Agents version is a `system.message` event. The feature is eligible for HIPAA readiness and for zero data retention, the latter with restrictions on Covered Models.

```json
{"role": "system", "content": "From here on, reply in bullet points."}
```